### `claude mcp login <name>` before a manual retry

`claude mcp login <name>` is the shell command to run when a remote Model Context Protocol (MCP) server that dropped during a `claude -p` run or an Agent SDK session needs you to sign in again. It applies when `claude mcp list` shows the server.

```
claude mcp list
claude mcp login <name>
```

Run it before retrying the connection. To make the retry yourself, start the Claude Code `claude -p` run again, or reconnect the server from your Agent SDK code.